Strict validation brought down an esports organization's event pipeline overnight. Its schema listed every kind of Claude event the team had seen so far and threw an exception on anything else, so one unfamiliar event stopped the whole batch.

Handlers for the Compliance API Activity Feed are meant to be forward-compatible, because the feed already produces hundreds of distinct activity types and new ones ship. Three habits keep an integration running:

1. When an activity's `type` is unrecognized, pass it through instead of rejecting it.
2. Treat an unrecognized `actor.type`, the value that says what kind of performer acted, the same way.
3. Ignore any field the handler does not expect.

For the pipeline this means storing `type` and `actor.type` as plain strings, not closed enumerations, and adding a default branch that forwards the activity. Special handling for known types such as `claude_chat_created` can stay as it is.